Kwame has just taken over as the security lead for a team that runs CockroachDB. His predecessor left a to-do list that mentions logging, certificates, sign-on and encryption, and he wants to know which of these he can work through from Claude Code.

The security and governance skills of the CockroachDB plugin for Claude Code address these topics. As given in the plugin's marketplace listing, the domain covers five subjects: audit logging, TLS certificates, SSO/SCIM, CMEK encryption and compliance documentation. Security and governance is one of 9 operational domains, and its skills are part of the 22+ structured skills that ship with the plugin. Kwame gets them by running `claude plugin install cockroachdb` and then setting the plugin's connection environment variables for his cluster.